**Open internet access just means the agent can read pages, correct?**

*New to Claude Managed Agents here. I want my agent to browse freely and I assume that's harmless because it's only looking.*

It can write as well as read. Under `unrestricted` networking in a Claude Managed Agents (beta) cloud environment, the agent's `bash` tool, which runs shell commands in the sandbox, is able to send any kind of request. That covers posting data, submitting forms, calling APIs and running scripts that alter data on outside sites. On some sites, merely fetching a URL is enough to change something.

These actions are also taken on your behalf. The agent might break a site's terms of service, or leave new accounts and records behind on that site.